**Q: Quick one: `defer_loading` next to `type`, or somewhere else, for the computer toolset?**

Somewhere else. On a `computer_toolset_20260801` entry in the Claude API, `defer_loading` doesn't sit on the entry beside `type`. Move it into `configs`, the object that holds per-member settings (a member is one of the toolset's actions, such as `zoom` or `left_click`).

One rule comes with the move: every enabled member must get the same `defer_loading` value, so you can't mix settings across the actions you leave on.

Treat this as part of a wider cleanup when migrating from `computer_20251124` or `computer_20250124`. The computer toolset is a client toolset, and client toolset entries don't support certain other options either. Remove any of those that your old entry carried.